Having no website yet is not a barrier to getting a page designed by Claude. Instead of linking their own site, the user links a page they like, and the design work starts from that link. This route is offered by Website Redesign & Landing Page Design, a plugin in the Claude marketplace that otherwise redesigns a site the user already has.